Connect token expiry is tracked the same way under all three certificate options of a Claude Enterprise MCP tunnel: setup token, your own CA, and your own server certificate. The date appears on the tunnel's page in claude.ai, which an Owner or Primary Owner opens from **Organization settings > Tunnels**. Replace the token ahead of that date, because requests through the tunnel fail after it expires.